**Q: So to run the long-horizon coding agent demo against my own repository, I have to commit a copy of the prompts there?**

A: You don't. The fix applied in the archived repository anthropics/riv2025-long-horizon-coding-agent-demo sets `PROJECT_ROOT`, the variable that `claude_code.py` uses to locate its prompts, in the subprocess environment built by `bedrock_entrypoint.py`:

```python
# In run_agent_background(), in the env setup block:
env['PROJECT_ROOT'] = '/app'
```

With that value, `claude_code.py` finds the prompts baked into the Docker image at `/app/prompts/`, whether or not the target repo contains any. LEARNINGS.md still lists a root fix as needed, with two options: the default in `os.environ.get('PROJECT_ROOT', os.getcwd())` should fall back to `/app` rather than the working directory, or `bedrock_entrypoint.py` should always set `PROJECT_ROOT` explicitly.